**I'm running Claude Code in VS Code and got "a hook changed this call's input after auto mode reviewed it". I wrote a mod that edits tool inputs, so do I have to rewrite it?**

Probably not. Some VS Code sessions and some interactive terminal sessions use that wording for the auto mode denial that elsewhere reads `a hook changed this call's input after the model wrote it`. In both cases a hook altered the input after the review.

In sessions with your wording, Claude's repeated call keeps the first change your mod made. A `tool.call` hook still runs on the repeat, but any further change it makes is dropped. Leave your mod as it is unless Claude says in its reply that auto mode couldn't check the call.